**`onActiveSpeakerChange` and `onReaction` (Zoom Apps SDK)**

`onActiveSpeakerChange` and `onReaction` are Zoom Apps SDK events that both identify a participant by `participantId`. The first fires when the active speaker changes and also provides `screenName`. The second fires when a participant sends a reaction and also provides `reaction`. Each one must appear in the `capabilities` array of a successful `zoomSdk.config()` call before its listener is added.

```javascript
zoomSdk.addEventListener('onActiveSpeakerChange', (event) => {
  const { participantId, screenName } = event;
});

zoomSdk.addEventListener('onReaction', (event) => {
  const { participantId, reaction } = event;
});
```